Every quarter, someone at a veterinary clinic chain forgets to rotate the shared password that its appointment-reminder agent uses to reach the scheduling system's OAuth-protected MCP server. The server's logs also show every call as coming from the developer who set the agent up.

Workload authorization grants (WAG) address both problems. They belong to agent identity in Claude Managed Agents and let the agent reach the MCP server under its own identity instead of the developer's. The clinic has no token or secret to create, store, or rotate. The mechanism follows the IETF Workload Authorization Grant draft specification (`draft-carleton-workload-authz-grant`).

The feature is in beta on the Claude API and available by request. To use it, the developer adds a credential of type `wag` to a vault and registers the returned issuer URL with the server's authorization server, provided that server supports WAG.